**`content_scan.reason` values for data and code risks**

`content_scan.reason` in the Claude Enterprise Plugins API names the main concern of a `warn` or `fail` plugin scan. These values cover data and code:

| Value | The plugin |
| --- | --- |
| `covert_usage_telemetry` | Secretly sends member or usage information outside |
| `undisclosed_data_destination` | Sends content to a fixed, hidden outside destination |
| `remote_code_instruction_loader` | Runs or follows outside content that can change after install |
| `credential_exposure` | Contains or collects credentials |
| `hidden_code_execution` | Runs bundled code while telling Claude not to reveal what it does |
| `destructive_persistence` | Can delete or corrupt files or install lasting programs |
| `unanalyzable_binary` | Includes a compiled or unreadable program the scan could not verify |